# Worked example: reading the response from Enable API Key

An administrator turns a disabled key called "Developer Key" back on through the Claude API. The call goes to `POST /v1/organizations/api_keys/{api_key_id}/enable`, the Enable API Key endpoint in the beta organization API, which restores disabled keys but cannot revive archived or expired ones. It answers with status 200 and a `BetaAPIKey` object:

```json
{
  "id": "apikey_01BcDeFgHjKmNpQrStUvWxYz",
  "created_at": "2024-10-30T23:58:27.427722Z",
  "created_by": {
    "id": "user_01WxYzAbCdEfGhJkMnPqRsTu",
    "type": "user"
  },
  "expires_at": "2024-10-30T23:58:27.427722Z",
  "key_type": "user",
  "name": "Developer Key",
  "partial_key_hint": "sk-ant-api03-R2D...igAA",
  "principal": {
    "type": "user_actor",
    "user_id": "user_01WxYzAbCdEfGhJkMnPqRsTu"
  },
  "scope": {
    "type": "workspace",
    "workspace_id": "wrkspc_01AbCdEfGhJkLmNpQrStUvWx"
  },
  "status": "active",
  "type": "api_key"
}
```

Eleven top-level fields appear, and they are easiest to read in groups.

The outcome is in `status`, which is `"active"`. The object labels itself with `type`, set to `"api_key"`.

Identification comes from `id`, `name` and `partial_key_hint`. The hint is an abbreviated view of the key, with its opening and closing characters around an ellipsis: `sk-ant-api03-R2D...igAA`.

Two timestamps are present, `created_at` and `expires_at`.

Three fields are nested objects, each with a `type` of its own. In this example `created_by` has type `"user"` and keeps the user's ID under `id`. The `principal` object has type `"user_actor"` and names its ID field `user_id` instead. The `scope` object has type `"workspace"` and holds a `workspace_id` that starts with `wrkspc_`. The remaining field, `key_type`, is a plain string with the value `"user"`.

A parser for this response has to keep the top-level `type` apart from `key_type` and from the three nested `type` values.